**Benchmark output in skill-creator: which file, what path, what structure?**

Benchmark mode in skill-creator, a skill in Anthropic's claude-plugins-official repository, produces `benchmark.json`. Its location is `benchmarks/<timestamp>/benchmark.json`.

Four keys sit at the top level. `metadata` describes the benchmark run, such as the skill's name and when the benchmark was run. `runs` is an array of individual run results. `run_summary` holds statistical aggregates for each configuration, meaning `with_skill` and `without_skill`, along with the difference between them. `notes` collects freeform observations from the analyzer. The schema for the file is documented in skill-creator's `references/schemas.md`.